**Comparison: three nested arrays and what each one accepts**

A Claude Messages API request that uses search results can involve three `content` arrays, and each has its own rule. A `search_result` block holds text from your documents plus a `source` and `title` for citation. A `tool_result` block is how your application returns a custom tool's output. The rules hold on every model.

| Array | What it accepts when search results are involved |
| --- | --- |
| User message `content` | `search_result` blocks together with any other block type, such as text, images or documents |
| `tool_result` `content` | Only `search_result` blocks, as soon as one is present |
| `search_result` `content` | Text blocks only, with no images or other media |

The middle row is the one that the following array breaks. As the content of a tool result, it returns a validation error because it combines two block types:

```json
[
  { "type": "text", "text": "Figures last updated in March." },
  {
    "type": "search_result",
    "source": "https://docs.company.com/pricing",
    "title": "Pricing Plans",
    "content": [{ "type": "text", "text": "Starter costs $10 per user per month." }],
    "citations": { "enabled": true }
  }
]
```

Moving the first sentence one level down repairs it. Placed as another text block in the search result's own `content` array, the supporting line passes validation and becomes something Claude can cite.

The same move doesn't work for a screenshot. An image is refused inside a search result by the bottom row, and the middle row keeps it out of a tool result that contains search results.

Assistant messages have no row in the table. They can't carry `search_result` blocks at all, and an assistant message that includes one is rejected.